Voice actors are booked for Monday morning, and an audio-drama studio's developer intends to have Claude write the long scripts starting at midnight on Sunday. The plan assumes that everything lands within minutes.

The scripts go through the Message Batches API with extended output, a beta feature enabled by the `output-300k-2026-03-24` header that permits up to 300,000 output tokens on models such as Claude Opus 5.5. One response of 300,000 tokens can take over an hour by itself.

A batch as a whole might need up to 24 hours. Many complete sooner, but the actual time depends on the size of the batch, current demand and the studio's request volume. A batch can also expire without finishing inside those 24 hours. The developer plans around that window and moves submission to Friday, which leaves time to resubmit anything that expires.